A system card exists for Claude Opus 5, and it covers two subjects: the safety evaluations of the model and the deployment decisions made for it. Its URL is https://www.anthropic.com/claude-opus-5-system-card, on the anthropic.com domain rather than on platform.claude.com. This card is about Claude Opus 5 specifically, the legacy Opus model that was released on July 24, 2026 and that has the ID `claude-opus-5` on the Claude API.